Priya runs six Claude Code sessions in tmux and keeps switching panes to see whether any of them has stopped to wait for her. She started a script that scrapes screen text to feed her status bar, and it breaks constantly.

Claude Code 2.1.145 (May 19, 2026) offered a cleaner input. It added a JSON output mode that lists live Claude sessions:

```bash
claude agents --json
```

The listing is meant for scripting, with tmux-resurrect, status bars and session pickers as the named uses, so Priya's script can parse structured data and drop the scraping.

That release also helped without any script. The terminal tab running `claude agents` began to show in its title how many sessions were awaiting input, so a window she has alt-tabbed away from tells her when an agent needs attention. `claude --version` confirms which version she has installed.